# Worked Example: Summarizing a Screen Recording with Claude Opus 4.6

A developer has a screen recording of someone stepping through a dashboard. She wants a written summary of each screen and the numbers shown on it, and she wants to see where errors enter the process.

**Preparing the input.** Claude Opus 4.5 and Claude Opus 4.6 can analyze a video once it has been broken into frames, so she extracts still frames from the recording. Either model suits the job, because both outperform previous Claude models on image processing and data extraction, especially with multiple images in context. Their stronger vision also extends to computer use, where they read screenshots and UI elements more reliably.

**Adding a closer look.** Some figures are small, so she gives Claude a crop tool for zooming in on relevant regions. That ability, offered as a tool or as an agent skill, has produced consistent uplift on image evaluations. She follows Anthropic's recipe at https://platform.claude.com/cookbook/multimodal-crop-tool.

**Deciding on structure.** Claude handles most multistep reasoning internally through adaptive thinking and subagent orchestration. Her wish to inspect intermediate outputs, however, is one of the two reasons to use prompt chaining, which divides a task into sequential API calls. The other reason is enforcing a particular pipeline structure.

**Running the chain.** She uses self-correction, the most common chaining pattern:

1. The first Claude API call drafts the summary from the frames.
2. The second call has Claude review the draft against her criteria, such as whether every screen is covered.
3. The third call has Claude refine the draft according to the review.

Since the three steps are separate calls, she logs each output, and she can evaluate a result or branch at any point.